Requiring at least one list element or giving a string a date format are examples of type-specific constraints on a structured outputs schema. In the Claude Java SDK, which generates the JSON schema from your classes, you express them with Swagger Core (OpenAPI 3) annotations. The minimum item count goes in `@ArraySchema`, the string format goes in `@Schema`, and both are imported from `io.swagger.v3.oas.annotations.media`.

```java
@Schema(format = "date")
public String publicationDate;

@ArraySchema(minItems = 1)
public List<String> authors;
```